Consider a primary thread's agent in Claude Managed Agents (beta) that calls four copies of one subagent. The session now has multiple threads associated with a single `agent`. Once they go idle they still count until you archive them. What they count against is the session's ceiling of 25 simultaneous child threads, which leaves out the primary thread, advisor consultation threads and threads of workflow runs.